Choosing, archiving and labeling a Space appear in the tool names `choose_space`, `archiveSpace` and `addSpaceLabel`. Runtime changes, source connections and content sync appear in `applySpaceRuntimeChanges`, `analyzeSpaceSourceConnection` and `acknowledgeSpaceContentSync`, while `cancelBuild` and `askDocs` refer to builds and docs. All eight are listed in the Claude marketplace as tools of the Spacefast plugin, which is used to publish and manage a team's Spaces.